An online chess school already uses the `anthropic` crate to explain students' games. Now the operations lead asks for a second small Rust program that deals with the administrative side of Claude Platform instead of sending messages. The developer starts from a plain `cargo add anthropic`, finds nothing for the job, and begins sketching raw HTTP calls.

What she needs is the Admin API, and the Anthropic Rust SDK supports it. The support is optional, so it arrives only when the project turns on the Cargo feature named `admin`:

```bash
cargo add anthropic --features admin
```

A Cargo feature is a named switch that adds part of a crate to the build, and `admin` is the switch that adds the Admin API. Because the Rust SDK is in beta, minor releases before version 1.0 can include breaking changes.